An admin at a meeting-notes product archived the workspace that customer requests ran in before migrating anyone. A background worker is now retrying token refreshes in a loop.

Stop that worker at once. The product uses Linked billing, the Claude API beta in which customers pay for Claude usage through their own Claude organization, and the archived workspace was the OAuth app's default workspace, where requests with customers' own access tokens run. The effects depend on timing:

| When | Customer with a refresh token | Customer without one |
| --- | --- | --- |
| Before a new default workspace is chosen | Refreshes get `invalid_grant` | Access token stops working within a few minutes |
| After one is chosen | A refresh ends the connection | Stays linked |

If the loop is still running when the admin picks a new default workspace in the Claude Console, its refreshes end those customers' connections.